**Q: Our proxy in front of Amazon Bedrock requires a custom header on everything. I thought the Claude apps gateway's `headers:` went on every outbound request, but token-counting calls arrive without it. Bug?**

That is the intended behavior. The fixed headers in an upstream's `headers:` map (Claude Code v2.1.277 or later on every replica) are left off two kinds of request. One is Amazon Bedrock's `CountTokens` call, which the gateway makes for `/v1/messages/count_tokens` and also for a request the client abandoned. The other is the Workload Identity Federation token exchange.

The fix belongs in your proxy: configure it to pass `/model/{id}/count-tokens` without these headers. Ordinary `/v1/messages` requests to Bedrock do carry them.